**Stream event logging in the AskUserQuestion HTML previews demo**

The server of the AskUserQuestion HTML previews demo logs each stream event that comes from the TypeScript Claude Agent SDK's `query()` call. Developers can watch the flow in the terminal while the branding assistant runs in the browser. Two examples of the output are:

```
[stream] system/init
block: tool_use (AskUserQuestion)
```

The second line names `AskUserQuestion`, the tool through which Claude asks clarifying questions in this demo. The dev server is started with `npm run dev`.